**I've been building agents for a while. My understanding is that "The expanding toolkit" at Code w/ Claude 2026 was pitched on the idea that agents now need more scaffolding around the model. Is that right?**

No, the session's description said the reverse. It stated that, over the previous year, "capabilities that used to require heavy scaffolding have moved into the model." Scaffolding here means the supporting machinery built around a model to supply an ability. The description of "The expanding toolkit" named four such capabilities: reliable tool use, context management, writing and running code, and computer use. It closed that list with "and more", so those four were given as examples and not as the complete set.